Picture a Claude Enterprise MCP tunnel host with no route to `api.anthropic.com`, or one that can't be handed a setup token. The engineer has to create the certificate authority (CA), and what happens next depends on the CA key. When the key must stay out of the deployment, the engineer makes a dedicated CA, issues the `mcp-proxy` server certificate, and renews it; that is "your own server certificate". When the key may sit in the deployment, the matching option is called "your own CA".